The briefing setup in Claude Cowork is not limited to legal work; it fits any role that fields fast questions about past decisions, including support and escalations, compliance and risk, finance, and engineering on-call. The steps stay the same: get a skill that knows where decisions are recorded (a tailored plugin, or one described to Claude), schedule it, run a brief on the question and verify the source line, then close the loop with a connector.